# Worked Example: Looking Up a Strategy in "The AI Investment Firm"

Anthropic's guide "The AI Investment Firm" lists, for each of nine kinds of firm, where to start with Claude and which processes are distinctive. This example follows two readers, one a venture investor and one an event contracts trader.

**Step 1: Find the category.** The nine are fundamental long/short and multi-manager; quantitative and systematic; market making and high-frequency trading; digital assets; event contracts; private equity; private credit; venture and growth; and wealth management and financial advisors. The investor falls under venture and growth, which is listed separately from private equity. The trader falls under event contracts, a category distinct from market making and from digital assets.

**Step 2: Read the starting points.** For the venture investor, the guide recommends sourcing, founder and market diligence, and portfolio KPI roll-ups, which aggregate key performance indicators across portfolio companies. For the trader, whose contracts settle on the outcome of events, the recommended tasks are contract resolution, cross-venue pricing and newsflow.

**Step 3: Note the distinctive process.** The venture and growth entry reads, "Turning sparse, messy company data into a comparable view." The event contracts entry reads, "Reading each contract's rules and resolution source."

**Result.** The investor leaves with three starting tasks and a process centered on making company data comparable. The trader also leaves with three starting tasks, plus a process carried out contract by contract.